**Tens of thousands of nonprofits: whose figure it is**

"Tens of thousands of nonprofits" is the figure that one Claude marketplace listing gives for the organizations that trust its fundraising and donor management platform. No more exact count accompanies the phrase. The platform in question is Givebutter, and the claim appears in the description of the app that Givebutter built to link its accounts with Claude.